What actually starts a bundled local MCP server is the `mcp_config` block under `server` in its manifest, which holds the command to spawn. The label saying whether the server is `node`, `python` or `binary` describes it but does not decide how it is launched. That descriptive label is `server.type`, and Anthropic's build-mcpb skill (mcp-server-dev plugin) calls it informational in its guide to MCPB manifests.

```json
"server": {
  "type": "node",
  "mcp_config": {
    "command": "node",
    "args": ["${__dirname}/server/index.js"]
  }
}
```